A novelist on Claude is close to his usage limit and has a question about his account, but he holds off asking the support bot because he suspects a long exchange with it will use up messages he wants for his manuscript. His worry is unfounded. Fin is Anthropic's AI support bot, reached through "Get help" in the menu under his initials or name, and chatting with Fin does not impact Claude usage or spend limits. The same applies to a developer watching a spend limit: a conversation with Fin does not count against it. The novelist can ask Fin his account question without affecting his Claude limits.